**I've used the Clinical Trial Forecast skill's README setup, which wants pandas installed. Can the generated simulation script import pandas too? And can I tweak inputs from the command line?**

The script cannot use pandas. Although the Clinical Trial Forecast skill as a whole needs Python 3 with numpy, scipy and pandas, its simulation brief restricts `simulate.py` to numpy, scipy and the Python standard library.

Command-line changes are a requirement. The brief says `simulate.py` must accept two kinds of override, one that selects a scenario by its id and one that sets a single parameter to a value:

```
--scenario <id>
--set <param_id>=<value>
```